Twenty-four tools in six groups make up the tool list of Era Context, a personal finance plugin in the Claude marketplace. The group is shown by the prefix of each tool's name. Knowledge is the largest group with eight tools, insights and transactions have five each, billing has three, accounts has two, and connections has one, which is `connections__connect_bank_account`.